Sharing the AWS account that holds an Enterprise Frontier Safeguards (EFS) bucket exposes the bucket to certain people. Those able to create IAM roles, and those with broad S3 and KMS rights, can end Anthropic's access, remove files, and read file metadata, review files and transcripts. To see which role performed a delete and under which source identity, enable logging for the bucket, bearing in mind that expiry by lifecycle rule goes unrecorded there. The feature that provides this record is CloudTrail data events.